**At shutdown, some of my async tool jobs are done but unreported and others are mid-run. Do I mark them all as failed?**

Treat the two groups differently. In the Python async tool loop tutorial for the Claude Messages API (`claude-opus-5-6`), `end_running_calls()` begins with `take_finished(0)`, which collects the final results that the loop never sent. Only the calls still in `running` get a `failed` result:

```python
unsent = take_finished(0)
stopped_text = (
    "This tool call was stopped before it finished. Its outcome is unknown."
)
for tool_use_id in running:
    unsent.append(
        {
            "type": "tool_result",
            "tool_use_id": tool_use_id,
            "content": f"{packages[tool_use_id]}: {stopped_text}",
            "status": "failed",
        }
    )
```

`packages` gives the package name for each call, so the content names the work first and then says that its outcome is unknown.